**Where an Archil EDGAR analyst's results end up**

A finished analyst in the Archil EDGAR demo of anthropics/claude-quickstarts leaves two outputs. The short one is a summary of five lines, posted as the session's final message. The long one is `reports/<session>/report.md`, stored on the shared Archil disk and readable wherever that disk is mounted. While the work is under way, each sandbox's log appears in the output of `start.sh`. The sessions themselves, one for every company or person passed on the command line, use the agent and environment IDs in `claude-lock.json` and are launched by `fanout.sh`.